**Organizations and invitations for MCP server hosting**

Inviting a member to an organization, listing invitations and cancelling one each have a matching tool in a Claude marketplace plugin for Model Context Protocol (MCP) servers: `invite_org_member`, `list_org_invitations` and `cancel_org_invitation`. The same plugin has `list_organizations`, named for listing organizations, and `get_organization_stats`, named for an organization's statistics. Together these make up the five organization tools of Manufact, a plugin that lets users deploy, monitor and manage MCP servers and MCP Apps in the Manufact cloud.